**Q: If I hide the webview overlay in Zoom camera mode, the app behind it keeps running, right?**

Right. In Zoom Apps SDK camera mode, `zoomSdk.drawWebView` renders the app's home URL off-screen as an overlay on the user's camera feed, and `zoomSdk.clearWebView()` hides that overlay while the app keeps running. The camera mode guide in the Zoom plugin from Anthropic's knowledge-work-plugins repository shows the call without arguments:

```javascript
// Hide webview (app keeps running)
await zoomSdk.clearWebView();
```

Exiting camera mode is a separate operation, done with `await zoomSdk.closeRenderingContext()`. The guide's quick start lists `clearWebView` beside `drawWebView` in the capabilities it passes to `zoomSdk.config()`.